Ingrid administers tooling for a furniture retailer with two very different codebases: the checkout service and a throwaway prototype for a store kiosk. She wants a careful automated check on the first and a light one on the second, and she worries that one choice will apply to both.

In Claude's Code Review, the review level, which sets how thorough a review is, is chosen for each repository. As an Owner on the company's Enterprise account, Ingrid opens Code Review admin settings and uses the Review level menu, which offers Quick, Standard (default) and Deep. She can select Deep for the checkout repository, getting the most thorough pass at the longest time and highest cost, and Quick for the prototype, the lighter pass that is fastest and costs the least. Standard, a balance of depth, speed and cost, is the default.